**Q: How do I stop the Messages API from resizing my images behind my back?**

Set `oversized_image` to `"error"` in the image block's `transformations` object:

```json
{
  "type": "image",
  "source": {"type": "file", "file_id": "<file id>"},
  "transformations": {"oversized_image": "error"}
}
```

With this setting, the Claude Messages API rejects a request whose image exceeds the model's maximum image size. The response is a 400 error that names the image's dimensions and the largest dimensions that fit, so you can scale the image deliberately and send it again. The image is never silently scaled down.

Without the setting you get the default, `"downsize"`, where the server shrinks the image to fit and doesn't tell you. The option is set on the individual image block.